A developer at a customer-support chatbot vendor has been reading setup instructions written for Claude Platform. They describe using a workspace to keep bucket-stored client traffic apart from everything else. His product calls Claude from Google Cloud, and he can't see where a workspace would do that job.

On Google Cloud the boundary is different. Enterprise Frontier Safeguards (EFS) is a beta feature that stores retained prompts and responses in the vendor's own bucket. On Claude Platform, a workspace separates EFS traffic from other traffic. On Claude Models on Google Cloud (Google managed), the Google Cloud project does the separating.

In practice he dedicates one project to end customers with EFS. On the models that EFS covers, that project refuses requests without an active user profile. The vendor's own traffic and clients without EFS belong in other projects.